`project_tag_key` objects fill the `data` array of a List Project Tag Keys response in the Claude Enterprise project tags beta. A `next_page` field sits beside the array. One response holds up to 20 tag keys unless you request more. A response with one key looks like this:

```json
{
  "data": [
    {
      "type": "project_tag_key",
      "id": "tkey_011CBw5RtN2mKq8sHbYx3LdZ",
      "key": "team",
      "allow_any_value": true,
      "created_at": "2026-11-12T16:40:09Z",
      "archived_at": null
    }
  ],
  "next_page": null
}
```